For chat and research, financial firms use Claude; for project-level work spanning files and apps, they use Claude Cowork; and quantitative and engineering teams use Claude Code. Time spent in Excel, PowerPoint, and Word is matched to Claude for Microsoft 365, while building and deploying custom applications on Claude is matched to the Claude Platform and Claude Managed Agents. This mapping appears in Anthropic's guide "Claude for the financial industry," which states that most firms in financial services run more than one of these Claude products.